The dashboard for a customer-support agent on Claude Fable 5.2 shows a large share of requests losing earlier reasoning, and the team cannot tell whether last week's patch helped. Their metric counts requests.

That unit misleads under preserved thinking, the Claude API check that requires a resent conversation to match the record in each `thinking` block's `signature`. After one edit to an earlier turn, the stale block fails again on every later request that replays it. A single long ticket that broke early thus adds many failures, and the per-request count overstates the damage.

The better measure is per conversation, with two questions for each ticket: did this conversation break, and at which turn? That count shows whether a fix worked. The team should regroup its logs by ticket and compare broken conversations before and after the patch.